Extended thinking, the deprecated Claude Platform setting that uses thinking type `"enabled"` and a `budget_tokens` budget, has no separate rules in four areas. Its thinking blocks, their display, streaming, and billing all follow the same rules as adaptive thinking. What a developer knows about those four topics for adaptive thinking also applies to a request that uses extended thinking.